"Our investment in AI agents has already delivered measurable financial impact for our company" was a statement that 80% of survey respondents agreed with, while 6% disagreed and 14% stayed neutral. By size, 72% of startups and SMBs (small and medium-sized businesses), 83% of mid-market companies and 79% of enterprises agreed. The result appears in the 2026 State of AI Agents Report on claude.com.